**Change request: tidy the Permissions tab of our Linked billing app**

*Proposed:* remove `org:billing_attribution` from our OAuth app in the Claude Console, turn on the newer permissions, and unlink early customers so that they start fresh.

*Background for approvers:* Linked billing is a beta feature of Claude Platform OAuth through which customers pay for their Claude usage in our product from their own Claude organizations. Our app carries the deprecated `org:billing_attribution` scope because we registered it before `billing:attribution` existed.

*Reviewer decisions:*

| Item | Decision | Reason |
| --- | --- | --- |
| Remove the deprecated scope | Deferred | The removal has no rollback. After the scope comes off the **Permissions** tab, the app can never have it again. |
| Turn on new permissions | Approved | This is where the upgrade begins. Enable `billing:attribution`, found under **Billing**, and enable **Offline access** too. |
| Unlink early customers | Rejected | The upgrade uses a repeat approval, which keeps the existing user profile and has no unlink before it. |

*Revised plan,* carried out in this order for customers who approved only the deprecated scope:

1. Someone with the Admin role opens the app's **Permissions** tab and switches on `billing:attribution` and **Offline access**.
2. They check that the app has a default workspace, the workspace where requests with a customer's own access token run.
3. Each customer goes through the same approval as when they first linked, with their existing user profile and still linked. The request asks for `billing:attribution offline_access`.

None of the three steps calls for taking the deprecated scope off the app, so that question needs its own change request.